Inside `Anthropic.Bedrock`, a NuGet package of the Anthropic C# SDK that is separate from the main `Anthropic` package, each Amazon Bedrock endpoint has its own client. `AnthropicBedrockMantleClient` is paired with `bedrock-mantle` and takes an optional `MantleAwsClientOptions` config object. `AnthropicBedrockClient` is paired with `bedrock-runtime` and is meant for the `InvokeModel` API. The endpoint your application calls determines which of the two to use.